**Q: Fable 5 and Fable 5.1 look identically priced to me. Does prompt caching cost differ at all, and where do 5.2 and the Mythos models land?**

The difference is in cache hits, the tokens read from an existing cache entry. Prices per million tokens:

| Models | Base input | 5m write | 1h write | Cache hit | Output |
| --- | --- | --- | --- | --- | --- |
| Claude Fable 5, Mythos 5 | $10 | $12.50 | $20 | $1 | $50 |
| Claude Fable 5.1, Mythos 5.1 | $10 | $12.50 | $20 | $0.25 | $50 |
| Claude Fable 5.2, Mythos 5.2 | $8 | $10 | $16 | $0.20 | $40 |

Moving from Fable 5 to Fable 5.1 cuts the hit price to a quarter and leaves everything else unchanged. Claude Mythos 5.2, Mythos 5.1 and Mythos 5 have limited availability.